**An analyst that builds on its earlier note**

Updating existing work rather than starting from scratch is the behavior that Anthropic's research-desk workshop, a Claude Managed Agents exercise in the cwc-workshops GitHub repository, points participants to in Act 3. After one analysis of a ticker, a second run on that ticker opens with the analyst locating its own previous note and revising it, which is visible in the session's first events. The workshop credits this to the desk's memory store, `desk-memory`.